**Each tool call through the MCP tunnel is its own HTTPS request, so our inspecting proxy can treat it like normal web traffic, correct?**

No. The Claude Enterprise MCP tunnel client connects over WebSocket to `elm.relay.anthropic.com` and `maple.relay.anthropic.com`, and all calls share the connection. A forward proxy that inspects those hostnames has to handle that connection as follows:

- Permit the WebSocket upgrade over HTTP/1.1.
- Accept binary messages as large as 128 KiB.
- Relay every binary message, ping, and pong without adding delay.

It must leave the `Authorization` and `X-Relay-*` headers unchanged too. Ask for no time or size limit on the client's connections, since closing one ends the calls on it.